**Skills in Claude Code**

Claude Code supports two ways of adding skills, which are repeatable workflows taught to Claude. A user can install them from the plugin directory, or check them into their own repository. Anthropic listed both routes in the getting-started steps of its December 18, 2025 skills announcement, next to separate steps for the Claude apps and the Claude Developer Platform.